**We have a proxy behind the Claude apps gateway and want to see spend per person. My understanding is that passing along user identity has to be switched on. Correct?**

Correct. Claude Code 2.1.233 added `forward_user_identity`, an opt-in apps gateway setting on Anthropic upstreams. When enabled, it sends the signed-in user's identity as headers, which lets a proxy behind the gateway attribute spend to each user.

Error forwarding in the gateway improved in that release too. For Vertex, Foundry and Claude Platform on AWS upstreams, 400 and 413 errors began carrying the upstream's own message. According to the changelog, this fixed a bug with auto-compact on the apps gateway.